**Troubleshooting: Claude Code runs at standard speed on Google Cloud**

This entry covers fast mode, Claude Code's faster and more expensive configuration, on Google Cloud's Agent Platform and on Claude Models on Google Cloud (Anthropic managed).

**`Using standard speed on <model> · fast mode wasn't available`**
The session has fallen back to standard speed, and your model's name appears in place of `<model>`. Run `/fast on` to make another attempt. Both providers can produce this terminal message.

**`Fast mode paused: your cloud provider refused a fast request · trying again in 30m`**
A fast mode request came back with a 403 or 404 error, so Claude Code dropped to standard speed. To retry without waiting, run `/fast on`. On Agent Platform, this behavior requires Claude Code v2.1.323 or later.

**A message containing `Fast mode needs Vertex region`**
This comes from `/fast` on Agent Platform. Opus 5.6 or Fable 5.2 is running somewhere other than the global region or the US or EU multi-region, which are the only locations where fast mode works on that provider. Non-interactive sessions in an unsupported region run at standard speed. Set a supported region in your shell before starting Claude Code.

**`"fastMode": true` is saved, but nothing is faster**
Neither Google Cloud provider acts on that value when it is stored in user, project, local, or managed settings. Type `/fast` in each interactive session, or, in non-interactive mode, supply fast mode through `--settings` together with a supported model in `--model`.